**Why developer trust matters before adding a Claude plugin**

Anthropic does not control which tools plugin developers make available. It also cannot verify that those tools will work as intended, or that they will stay the same over time. For these reasons, users are told to use only plugins from developers they trust. This caution appears on the Claude marketplace listing for the freee plugin, whose 13 tools, including `freee_api_post` and `freee_api_delete`, connect Claude to freee's products.